To know when its counterpart has connected, an instance of a Zoom App (main client or meeting) adds an event listener in the Zoom Apps SDK. In the Zoom plugin's pre-meeting settings example, the meeting instance uses that moment to ask the main client instance for settings. The event that signals the other instance's connection is `onConnect`, registered with `zoomSdk.addEventListener('onConnect', handler)`:

```javascript
zoomSdk.addEventListener('onConnect', async () => {
  await zoomSdk.postMessage({
    payload: JSON.stringify({ type: 'request-settings' })
  });
});
```